On launch nights, a concert ticketing site expects to measure about 8,000 fan-question prompts a minute before choosing which Claude model answers each one. The developer needs to know what that costs and whether anything caps it.

Token counting, the Claude endpoint that estimates input tokens before a message is sent, is free to use. Its cap is on requests per minute (RPM), set by usage tier:

| Usage tier | Token counting RPM |
| --- | --- |
| Start | 5,000 |
| Build | 10,000 |
| Scale | 20,000 |

At 8,000 calls a minute to `/v1/messages/count_tokens`, the site would exceed the Start tier's limit and fit within the Build or Scale limit. A team that needs more can request higher limits. These figures cover counting only, as message creation has its own separate rate limit.